A hotel group runs each of its properties in a different Claude Console workspace. Its guest-review reply service has to write responses for all of them, and the developer currently juggles one credential per property.

A single Developer API key, the secret that lets code call Claude, can cover the whole job. In the Claude Console's **Create key** dialog, the **Scope** setting decides which workspace the key works in. For a key that needs several workspaces, the choice is **Organization**.

That choice carries an obligation: each Claude API request made with the key must name a workspace in the `anthropic-workspace-id` header. The reply service therefore works out which property a review belongs to and sends that property's workspace in `anthropic-workspace-id` on the request. The requirement applies to every call the service makes with this key.